The Message Batches API on Claude Platform runs Messages API requests asynchronously, so a batch (a group of requests submitted together) takes time to finish. Most batches complete within 1 hour. The maximum is 24 hours, so code that waits on a batch should allow for a run much longer than the typical case.